When annotating a case in a Claude app eval, ask whether the detail helps someone interpret the score. Difficulty, source, user segment and language usually do, so the `/claude-api build-eval` layout puts them in the `tags` list of the `results.jsonl` row. The cut the developer cares about most goes first, because `tags[0]` groups cases under headers in the eval table; the remaining entries appear as chips beside the prompt in the eval and transcript views. Provenance IDs and raw annotator notes need no display and belong in `meta`, a field that is preserved but never shown.